**Q: Say I'm a marketer at Anthropic and Claude finds problems in my draft. What happens next? Does it all just get dumped on a lawyer?**

You and Claude Tag work on the flags first. In Anthropic's marketing legal review Slack channel, as described in its August 28, 2026 post, Claude Tag (Claude working inside chat tools like Slack) lists any flags along with specific instructions on how to address them, and it works directly with the person who requested the review to do so. A lawyer comes in for the remaining issues that need legal sign-off. For those, Claude Tag tags the appropriate product counsel, who can quickly review the flagged statements.